**Decision guide: how Zendesk chose a model and a place to run it**

Zendesk made two infrastructure decisions when it built custom agents, the AI agents that its customers create for their own service work. Anthropic's Zendesk case study records the reasoning behind each.

**Decision 1: Which model?**

- *Choice:* Claude Sonnet 4.6.
- *Quality evidence:* Sonnet 4.6 did "exceedingly well" on pilot tasks such as reading PDFs.
- *Efficiency evidence:* In Zendesk's own testing, Sonnet 4.6 reached decisions in fewer steps. Abhinay Kathuria, Director of AI/ML at Zendesk, said that a competitor model might arrive at the same conclusion but take four or five planning turns, whereas Sonnet could handle a lot of those cases in one shot.
- *Pricing rule:* Kathuria now makes the same argument to Zendesk's customers. "You can't just look at token price in isolation," he said. "You have to look at the cost per task."

**Decision 2: Where should the model run?**

- *Choice:* Amazon Bedrock.
- *Deciding factors:* Security and data locality.
- *Starting point:* Zendesk already runs its infrastructure on Amazon Web Services (AWS).
- *Effect on data location:* Model processing stays in the AWS hosting regions that Zendesk already uses, which helps it meet customers' data-residency and governance requirements.
- *Effect on vendor approval:* Zendesk says its customers don't have to approve or manage an additional cloud subprocessor.
- *Kathuria's summary:* "Our most important security benefit is that Claude runs through the AWS environment we already operate and govern."